**Q: Someone at my office mentioned "Fax.Plus" in connection with Claude. What is it?**

Fax.Plus is a plugin listed in the Claude marketplace, and it brings secure, cloud-based fax to Claude. Its one-line description is "Send and receive faxes securely from Claude", so it covers both directions: faxes going out and faxes coming in. The service is cloud-based, and its listing says that documents are transmitted without a fax machine. You manage your fax communications directly from Claude. The listing, at claude.com/marketplace/plugins/fax-plus, has an "Add to Claude" link and names the plugin's tools, such as `list-faxes`, `get-fax` and `list-contacts`.